A video editor waits for a usable file after each recorded Zoom interview and has asked the team's developer for a progress indicator and the file's location. The Zoom Meeting SDK for Windows converts a local recording to MP4 and reports on the conversion with two listener callbacks, both shown in the partner-built Zoom plugin (anthropics/knowledge-work-plugins). `onRecording2MP4Processing(int iPercentage)` supplies the progress percentage. `onRecording2MP4Done(bool bsuccess, int iResult, const zchar_t* szPath)` signals completion: `szPath` holds the saved file's path on success, and `iResult` holds the error code on failure. The plugin's completion handler reads:

```cpp
if (bsuccess) {
    std::wcout << L"Recording saved to: " << szPath << std::endl;
} else {
    std::cerr << "Recording conversion failed with error: " << iResult << std::endl;
}
```